It is mid-December 2026, and a caterer has a stack of holiday events to bill and two quotes to send for spring weddings. He knows that the tool he uses in Claude for this is being retired, and he has no time to change anything this week. He wants to know whether it will still do the job.

It will. The Claude changelog of December 7, 2026 says that the older Intuit QuickBooks connector can still be used until it stops working in January 2027. During that period he can send invoices, estimates and payment links with it. He can also get reports, bills, customers, payroll and loan details. When his schedule allows, he can switch to the replacement, the Intuit QuickBooks plugin, by adding it from Plugins and connecting his Intuit account.